**Completing the curl provider string for Claude Platform on AWS**

Signing a request with AWS SigV4 in curl involves a colon-separated provider string that ends with a region and a service. For someone creating a Claude Managed Agents session through the beta Create Session endpoint on Claude Platform on AWS, the first parts are `aws:amz:` followed by `$AWS_REGION`. The remaining slot, the service, takes the value `aws-external-anthropic`, so the whole string reads `aws:amz:$AWS_REGION:aws-external-anthropic` and is passed to the `--aws-sigv4` option.